**Q: Our marketplace for claude.ai org sync is on github.com, and one plugin lives in a different private repo. Is that allowed? Does it matter if the repos are under my personal account?**

On a Team or Enterprise plan, organization sync accepts a private github.com plugin source when it has the same owner as the marketplace repository, the repo holding `.claude-plugin/marketplace.json`. A private github.com repository under another owner doesn't qualify.

A personal account does matter. If the owner is a personal GitHub account and you add the marketplace on or after December 10, 2026, sharing the owner isn't enough: the source must also be in the marketplace repository itself. In that case, commit the plugin folder to the marketplace repository and reference it with a relative path such as `./plugins/deploy-tools`.